An alert wakes Jonas, the engineer on call, at three in the morning. He can see that something failed, but his real question is why it failed, and he would like his agent to pull up any analysis of the cause that is available in the company's Checkly account.

Checkly MCP, Checkly's official MCP server in the Claude marketplace, lists two tools for root cause analysis:

```
get-root-cause-analysis
get-error-group-root-cause-analyses
```

The first name is singular and gets a root cause analysis. The second is plural and gets the root cause analyses for an error group. The listing says the server allows inspection of "Rocky root cause analysis" and names root cause analyses among the things an agent should use it for, which is the situation Jonas is in.